**Q: The zero data retention status for Claude's structured outputs says "qualified." What is the qualification?**

Structured outputs, the Claude Platform feature that makes a response follow a JSON schema sent with the request, are eligible for zero data retention (ZDR) with conditions attached. One condition concerns models: restrictions apply to Covered Models. The other concerns the schema: it is cached for up to 24 hours since it was last used.

The JSON schema is the only thing cached. Your prompts are not stored, and neither are Claude's outputs. In a feedback classifier, for example, the customer's comment and the returned category and sentiment are not stored, while the schema describing those fields is cached, with the 24-hour limit counted from its last use.